**Decision guide: matching a request to a Zapier for Sales component**

Zapier for Sales, a plugin on the Claude marketplace, ships with six named components: `call-logging`, `lead-lookup`, `meeting-booked`, `new-lead-follow-up`, `proposal-tracking` and `sales-setup`. It also has a `SessionStart` component that runs when a session starts. This guide covers three of the six, sorted by what a sales rep wants done in or around the CRM, the system that stores contacts, leads and deals.

**If a call needs to be on record, use `call-logging`.** A request such as "log my calls to Salesforce" belongs here. The component pulls call notes and transcripts through Zapier from Plaud, Fathom, Fireflies.ai, Aircall and Dialpad, and the summaries are logged as CRM notes or tasks.

**If a record has to be found or annotated, use `lead-lookup`.** It searches through Zapier for contacts, leads and deals in Follow Up Boss, Salesforce, HubSpot, Pipedrive, Close or LeadConnector. Adding notes and tasks is part of its job, and so is answering questions about the pipeline.

**If the matter is a proposal or contract, use `proposal-tracking`.** Phrases like "send the proposal" and "contract status" point to it. PandaDoc and Docusign proposals are sent and tracked through Zapier, Stripe invoices are created once the proposals are signed, and the rep is alerted in Slack.

Both `call-logging` and `lead-lookup` can put notes and tasks into the CRM. With `call-logging`, those entries are summaries drawn from call notes and transcripts in the five call tools listed above.